**Breaking release, as anthropic-sdk-rust defines it**

A "breaking release", in the CLAUDE.md contributor guide of Anthropic's anthropic-sdk-rust repository, is a major version, or a minor one below 1.0. The guide describes it as rare and as a maintainer's call. Any behavior change that users could depend on waits either for a deprecation cycle or for the next such release. A small change that is only technically breaking doesn't warrant one, so its author describes the compatibility impact in the pull request instead of asking for a breaking release.